Staging deploys that run in a team's own code can be offered to an agent as a custom tool, described by a name, a short description and a JSON schema for its input. With the Python SDK, the tool's description is built as a dictionary and passed along with an agent name and a model, here `claude-opus-5-6`:

```python
from anthropic import Anthropic

client = Anthropic()

deploy_tool = {
    "type": "custom",
    "name": "deploy",
    "description": "Deploy a Git branch to staging",
    "input_schema": {
        "type": "object",
        "properties": {"branch": {"type": "string", "description": "Branch name"}},
        "required": ["branch"],
    },
}

agent = client.beta.agents.create(
    name="Release Agent", model="claude-opus-5-6", tools=[deploy_tool]
)
```

The method doing the work is `client.beta.agents.create`, part of Claude Managed Agents, which is in beta.